For checking a Zoom AI Services Scribe setup before running it, or for debugging one, a checklist sized at 5 minutes is available. It covers both preflight and debugging, and it is the operations resource of the `scribe` skill, part of the partner-built Zoom plugin in the GitHub repository anthropics/knowledge-work-plugins. The checklist is kept in the file named `RUNBOOK.md`.